Tomás runs an imaging study that piled up thousands of files in one project in the standalone Claude Science app. After adding it to Claude, he found three projects with nearly the same name and suspected the move had run twice.

The split is expected. A project with more than about 2,000 files or 10 GB may come over as several projects, with "(older chats)" or "(more files)" added after the name. He should treat those as parts of his original project and look in them for earlier conversations or extra files before deleting anything. Every project added from the app becomes a classic project in Claude, and Claude Science, which is in beta in Claude, can be used in it.